The head of sales operations at a medical equipment distributor has a team of reps who already do part of their work with AI. He is looking through the Claude marketplace and wants to know which add-ons were built with salespeople in mind and what they are meant to achieve.

Highspot by Seismic is one such plugin, and its listing names sellers as the intended users. The listing says the plugin embeds Highspot by Seismic tools, insights and agents "directly in your sellers' AI workflows." In practice, that describes bringing those three things into the AI work his reps are already doing. The purpose the listing gives is "to accelerate sales velocity and increase productivity to win more deals." That is the listing's own stated goal, so he should read it as what the plugin aims for.